During a late-night incident, an on-call engineer named Sofia is logged in to a bare server with a shell and little else. She needs to see which credentials sit in the Claude API vault that her company's agent relies on, and installing a client library would take too long.

One curl command against the beta List Credentials endpoint does the job. Sofia sets `VAULT_ID` to the vault's identifier and `ANTHROPIC_API_KEY` to her API key, then runs:

```bash
curl https://api.anthropic.com/v1/vaults/$VAULT_ID/credentials \
    -H 'anthropic-version: 2026-10-21' \
    -H 'anthropic-beta: managed-agents-2026-04-01' \
    -H "Authorization: Bearer $ANTHROPIC_API_KEY"
```

The request is a GET that carries the API version, the beta name `managed-agents-2026-04-01`, and the key as a bearer token. With no query parameters, it returns the first page of up to 20 credentials and leaves archived ones out.